**Q: One of my MCP tool's parameters should accept only a few fixed values. I can keep a regular TypeScript enum and hand it to Zod, right?**

Yes. The mcp-builder skill's Node/TypeScript guide in anthropics/skills (written for projects already on v1 of `@modelcontextprotocol/sdk`) defines a TypeScript enum and passes it to `z.nativeEnum(...)`. Zod is the runtime validation library used for tool inputs there. Two further calls are chained: `.default(...)` supplies a fallback value, and `.describe(...)` documents the field.

```typescript
enum ResponseFormat {
  MARKDOWN = "markdown",
  JSON = "json"
}

const SearchSchema = z.object({
  response_format: z.nativeEnum(ResponseFormat)
    .default(ResponseFormat.MARKDOWN)
    .describe("Output format")
});
```

Here `response_format` takes one of the enum's two values and falls back to `"markdown"`.